**Must I export an API key to run the Anthropic Terraform provider from my laptop?** *I always set `ANTHROPIC_API_KEY` in my shell out of habit.*

No, and that habit can get in your way here. At a terminal, sign in with the `ant` CLI by running `ant auth login`. The command stores your login in a profile, meaning a named configuration file, and the Anthropic Terraform provider (in beta) picks up that profile.

An exported `ANTHROPIC_API_KEY` or `ANTHROPIC_AUTH_TOKEN` takes priority over the login. If your shell sets either one, clear it so that the provider uses the profile:

```bash
unset ANTHROPIC_API_KEY
unset ANTHROPIC_AUTH_TOKEN
ant auth login
```